The talent team at a retail chain has asked its IT administrator to approve a hiring add-on for Claude. Before agreeing, he wants the exact names of everything the add-on exposes, so that he can record them in his review.

The add-on is BrightHire, and its Claude marketplace listing at claude.com/marketplace/plugins/brighthire names 11 tools:

- `search`
- `get_scheduled_interviews`
- `get_interview_context`
- `get_interview_summary`
- `get_call_ai_notes`
- `get_transcripts`
- `get_candidate_summary`
- `get_scorecards`
- `get_job_description`
- `get_interview_guide`
- `get_coaching_report`

Ten of the 11 names begin with `get_`, and the remaining one is `search`. The listing states BrightHire's purpose as searching, summarizing and analyzing hiring data, so the administrator can copy these identifiers into his review next to that description.